Looking for the price of continuing a paused Claude turn leads to one of two places. For the rates of a given model, such as `claude-sonnet-5-6`, consult model pricing, which lists them per model. When the requests go through a cloud platform, for example Microsoft Foundry or Amazon Bedrock, consult cloud platform pricing. Those rates are applied to every served request of the turn, retries included, under the beta feature called Resumable Messages.